**Only admins can permanently delete a Smart Report, right? Which event should I watch?**

Admins aren't the only ones. A Smart Report can be permanently deleted by an organization admin or by the delegate who ran it, meaning a member the organization allowed to run reports on a limited scope. The Compliance API (`GET /v1/compliance/activities`) records the deletion as `claude_insights_report_deleted`. The activity covers an archived report whose document was removed, and its `report_id` field, such as "insr_01HX...", names the deleted report. Removal of the document doesn't guarantee removal from the organization's report list; the optional `purge_confirmed` boolean on the same event says whether that also happened.